The Video SDK licensing reference is a file in the Zoom Plugin for Claude, a partner-built plugin kept in Anthropic's knowledge-work-plugins repository on GitHub. Titled "Video SDK Licensing and Account Prereqs" and stored at `partner-built/zoom-plugin/skills/video-sdk/references/licensing-and-entitlements.md`, it opens with two questions it calls common forum questions: "How do I assign a Video SDK license to a user?" and "Why does Video SDK feature X not work on this account?" The rest of the file gives questions to ask and admin guidance for answering them.